# How to start with the Airwallex Developer connector in Claude

The Airwallex Developer Model Context Protocol (MCP) server makes Airwallex documentation, API references and sandbox testing tools available directly in Claude, so that developers can integrate with Airwallex capabilities. The steps below show one way to approach it, with the tools grouped by name.

**Step 1: Have sandbox credentials ready.** Airwallex sandbox credentials, the credentials for the test environment, are what a developer uses to get started with this server.

**Step 2: Add the connector.** The Airwallex Developer page in the Claude marketplace has an "Add to Claude" link.

**Step 3: Find the documentation tools.** There are two of them, `search_public_docs` and `read_integration_best_practices`.

**Step 4: Identify the tools for the feature being integrated.** A developer working on transfers has three: `create_transfer`, `list_transfers` and `simulate_transfer_result`. For payment links there are two, `create_payment_link` and `list_payment_links`.

**Step 5: Note the simulation tools.** The server includes two. One is `simulate_transfer_result`, which already appeared in step 4 because it also belongs to the transfer group. The other is `simulate_create_deposit`, which concerns deposits. Neither simulation tool is named for payment links.

This sequence is a suggested path through the tool names and is not an order that Airwallex prescribes.